# Building a drift monitor for plugin marketplace defaults

A drift monitor compares configuration today with configuration yesterday. For plugin marketplaces in a Claude Enterprise organization, one value worth watching is `default_installation_preference`, the installation setting that a marketplace hands to plugins without their own organization-wide setting. The Plugins API (Claude Enterprise only) shapes how such a monitor has to work.

**Watch the marketplace, not the plugins.** When the default changes, no plugin's `updated_at` moves and no per-plugin event is written. The only event is a single `marketplace_updated`. A monitor that sorts plugins by modification time sees nothing.

**Take snapshots with a read-only key.** Both read endpoints accept `read:plugins`. `GET /v1/organizations/plugin_marketplaces` returns the collection, newest `created_at` first, with `limit` from 1 to 1,000. `GET /v1/organizations/plugin_marketplaces/{marketplace_id}` returns one marketplace. The unfiltered list also contains members' personal marketplaces, whose default is `null`, so narrow it with `owner_type="organization"` (`"user"` selects the other kind, and `source` is a second filter). The Python SDK requests further pages while the loop runs:

```python
client = anthropic.Anthropic()

snapshot = {}
for marketplace in client.organization.plugin_marketplaces.list(owner_type="organization"):
    snapshot[marketplace.id] = marketplace.default_installation_preference

one = client.organization.plugin_marketplaces.retrieve(
    "marketplace_01Lp8uM5qS1yG6tV3aW4kQ7r"
)
```

**Expect one event that snapshots cannot explain.** Rewriting the value a marketplace already holds does nothing. A marketplace that never had a default is different: it displays `not_available` while storing no setting, and its first write is treated as a change whatever the value. If someone writes `not_available` there, both snapshots read `not_available`, yet a `marketplace_updated` event exists. The monitor should accept that pairing as legitimate.